The Artemis case study, published by Anthropic about a cybersecurity startup building on Claude, describes what happens in traditional security workflows after a detection fires. Hours of manual work follow: copying IP addresses into threat intelligence tools, pulling cloud logs, and cross-referencing across disconnected systems. After all that effort, the case study says, most alerts turn out to be benign.